**Primary thread and child thread, defined (Claude Managed Agents, beta)**

The primary thread of a session is identified by a null `parent_thread_id`. A child thread is any session thread on which that field holds a value. The distinction decides where live text previews appear in a multiagent session: the session-level stream previews the primary thread, and each child thread is previewed only on its own thread stream. The threads of a session are listed with `GET /v1/sessions/{session_id}/threads`.